**Silence from Claude Tag in a channel that spans organizations**

Ordinary messages get no response whatsoever from Claude Tag in a Slack channel whose Enterprise Grid workspaces are paired to different Claude organizations. To learn why Claude is quiet there, mention it directly or address it in a thread it has already joined. Only those two actions bring out its explanation, the refusal stating that the channel is "shared among several Claude workspaces" and that Claude cannot respond in it.